**Members keep sending access requests from claude.ai/science. I assumed the Remote Control setting only affects Claude Science server connections, so can I just flip it on?**

It does more than that. On Team and Enterprise plans, **Remote Control** in **Organization settings > Claude Science** lets members connect a server or cluster with remote control. Combined with **Members' computers**, it also lets them run code directly on their own computer where that's supported, with less protection for their files. Changing it changes it in Claude Code too.

The requests come from the setting being off, which is the default. In that state, members may see **Request access** at claude.ai/science. Owners can review what's been submitted on the **Requests** tab in **Organization settings**.